# Design note: separate Owner controls for Claude Code cloud work under the unified HIPAA configuration

On Claude Enterprise plans with the unified HIPAA configuration applied, Claude Code's cloud features aren't governed by a single switch. Three controls sit apart from the **Cloud sessions** toggle, and each needs its own decision.

**Scheduled tasks.** Turning **Cloud sessions** off doesn't stop cloud scheduled tasks. They run whenever the **Scheduled tasks** toggle at **Organization settings > Capabilities > Automation** is on, so an organization that doesn't want them must make sure that toggle is off. Turning it on also releases overdue work: any task that came due while the toggle was off runs once, somewhere between seconds and about an hour later.

This timing explains the review step. Developers can see their cloud scheduled tasks only while the toggle is on, and each person sees only their own. An administrator should therefore ask developers right away, once the toggle is on, to review their tasks and pause or delete unwanted ones. On the web the task list also needs **Cloud sessions** on, so with **Scheduled tasks** on and **Cloud sessions** off, tasks run but the web list isn't available.

**Reachable domains.** An Owner sets which domains cloud sessions can reach. A developer who needs one asks an Owner to allow it by its exact name. Wildcard entries are skipped, as are internal names such as those ending in `.internal` or `.local`.

**Sharing.** Session sharing stays off after cloud sessions are enabled. It becomes possible when an Owner turns on **Share cloud sessions** at **Organization settings > Data and privacy**.